A bakery owner pays her staff through Gusto and asks how far an assistant will go inside that system. She wants the hours entered, but she wants the final action to be hers.

With Gusto connected, the plan-payroll skill in Anthropic's Small Business plugin stages the run, meaning it prepares the run in Gusto for the owner to submit. The payroll-prep skill writes the approved inputs with `update_payroll`, and `run_payroll` is never called.

Staging has a condition: it holds only when the connected system actually returned a roster and a schedule. If that system reports employees but delivers none, payroll-prep stops the staging path. The chain then ends on the run sheet, the person-by-person pay listing, and Claude states this plainly. In either case the baker is the one who submits payroll.